**Files and Skills dropped their beta headers, so I removed `anthropic-beta` from my vault requests as well. Was that right?**

No. The Files and Skills APIs are out of beta, but vault and credential endpoints belong to Claude Managed Agents, which still requires the beta header on top of `anthropic-version` and an API key:

```
GET /v1/vaults
anthropic-version: 2026-10-21
anthropic-beta: managed-agents-2026-04-01
x-api-key: <key>
```

The key can go in `x-api-key` or be sent as `Authorization: Bearer <key>`. If you use the SDK, it adds the beta header automatically for `client.beta.vaults.*` calls. Be careful about applying it everywhere: memory store endpoints use `agent-memory-2026-07-22` instead, and sending both headers on a memory store request returns a 400.